**Q: We run our service desk on Freshservice. A colleague told me Anthropic's Operations plugin comes with ServiceNow included and that we'd connect Freshservice ourselves. Is she right?**

She is. In the Operations plugin from Anthropic's knowledge-work-plugins repository, service management tools fall under the ITSM category, which plugin files refer to with the placeholder `~~ITSM`. ServiceNow is the one included server for that category. Freshservice appears among the other options, along with Zendesk and Jira Service Management. The plugin describes its workflows by category rather than by product, and any MCP server (the connector to a tool) in the category works. Once a Freshservice MCP server is connected, `~~ITSM` in the plugin's files refers to Freshservice.